`always_ask` is one of two permission policy cases in which `ant beta:sessions connect` asks for a decision on a tool call; the other is `auto` when no determination was made. With a Claude Managed Agents session paused on such a call, the terminal view of Anthropic's `ant` CLI replaces its input line with "Allow tool call?". Three answers are offered: "Yes", "No", and "No, and tell the agent why".